An attorney checking an element chart can hover over an evidence cell to read the exact quote behind it, through a comment in Excel or a note in Google Sheets. That quote and its pin cite sit in a hidden source column beside each evidence column, and an empty `Verified` column waits for the reviewer's mark. Rows correspond to elements, or to element × target pairs when more than one target is being compared. This layout is specified by `/claim-chart`, a skill in the litigation-legal plugin of Anthropic's claude-for-legal GitHub repository.